# Four mistaken beliefs about project tags in the Claude Admin API

**"The beta header is only needed for requests that change something."** Project tags are in beta, and `ce-project-tags-2026-10-09` has to accompany every request, reads included. Leaving it off can make all requests return `404`. If the header is present and the `404` errors continue, one remaining possibility is that the organization doesn't have access to project tags.

**"After a `429`, resend straight away."** The response says how long to hold off. Read the `retry-after` header, wait that many seconds, and only then repeat the request. A `503` is handled more simply: send the request again.

**"A `503` on a `POST` means that nothing changed."** The change might be in place despite the error. This doesn't make a retry risky, because sending the same request a second time leaves the same result.

**"A report showing the old value proves that tagging failed."** A report can show the previous value, or none, shortly after a project tag changes. For a recent change, check the report again later. For an older change, ask three questions:

- Did the usage come before the tag?
- Does the usage have no project?
- Was the project upgraded?

As an example, an admin changes a project's `team` tag from `search` to `ranking` at noon and still finds `search` in a report five minutes later. The right step is to look again later. If `search` appears a month on, the three questions apply, starting with whether the usage in view predates the change.